**Q: Reviewing a colleague's Python MCP server, I saw the auth settings built from a dict. Wouldn't wrapping the issuer in `AnyHttpUrl` be cleaner? A URL is a URL.**

That change would alter the value. `AnyHttpUrl(ISSUER)` would add a trailing slash, and the issuer (the authorization server's identifier) is compared character by character, so `https://auth.example.com/` and `https://auth.example.com` count as different. The Python example in the Model Context Protocol (MCP) authorization guide uses `AuthSettings.model_validate`, from the MCP Python SDK, because it leaves the string untouched:

```python
ISSUER = "https://auth.example.com"
MCP_SERVER_URL = "http://localhost:3000/mcp"

settings = AuthSettings.model_validate(
    {
        "issuer_url": ISSUER,
        "resource_server_url": MCP_SERVER_URL,
        "required_scopes": ["mcp:tools"],
        "validate_token_resource": True,
    }
)
```

Keep the dict form, and copy `ISSUER` exactly from the `issuer` value in your authorization server's metadata.